# Briefing: `/auto-mode-setup` Reaches Amazon Bedrock, Google Cloud, and Microsoft Foundry

**What was announced.** An entry in Anthropic's Claude changelog reported that `/auto-mode-setup`, a command in Claude Code, had become supported in sessions on three cloud platforms: Amazon Bedrock, Google Cloud, and Microsoft Foundry. The entry is filed under the Engineering department and the API account type. Its illustration shows terminals on Vertex, Foundry and Bedrock running the command and displaying the setup it proposes.

**Where the command runs.** According to the changelog entry, `/auto-mode-setup` now works in each of these situations:

- in sessions on Amazon Bedrock;
- in sessions on Google Cloud;
- in sessions on Microsoft Foundry;
- behind the Claude apps gateway;
- with telemetry turned off.

The headline names only the three cloud platforms, while the body of the entry adds the gateway and the telemetry-off case.

**What the command does.** Anthropic describes `/auto-mode-setup` as "a guided setup that teaches auto mode about your environment." It draws on two inputs. The first is the user's project, which the command reads. The second is the user's recent sessions in that project. From these two inputs it drafts entries for the setting named `autoMode.environment`. The result is a draft, which is proposed to the user for acceptance.

**Who is affected.** A developer who runs Claude Code through Amazon Bedrock, Google Cloud, or Microsoft Foundry can use the guided setup in those sessions to produce `autoMode.environment` entries from the project and its recent session history.